The business-pulse skill in Anthropic's small-business plugin sets out what Claude should do when an owner asks for an update on the business: dispatch all tool calls in parallel right away, then present the pulse (the business briefing) in a single response. The skill's gotchas file shows this as the Good example:

```
Owner: "catch me up on the business"
Claude: [immediately dispatches all parallel tool calls]
        → presents pulse in one response
```